Parents running a school bake sale email their purchases in plain sentences. The developer's Rust program begs Claude in the prompt to "answer in JSON only", then trims the reply by hand before deserializing it.

Structured outputs replace that routine. In the Anthropic Rust SDK (beta), `parse()` makes Claude reply with JSON that matches a Rust type and deserializes it. The method needs the `schemars` Cargo feature:

```bash
cargo add anthropic schemars serde --features anthropic/schemars,serde/derive
```

```rust
#[derive(serde::Deserialize, schemars::JsonSchema)]
struct Order {
    product: String,
    /// Unit price in dollars
    price: f64,
}

let params = MessageCreateParams::builder()
    .model(Model::ClaudeOpus5_6)
    .max_tokens(1024)
    .messages([question])
    .build();
let reply = client.messages().parse::<Order>(params).await?;
```

The target type is named in `parse::<Order>`, and the parameters come from the ordinary builder. The deserialized `Order` is then available in `reply.parsed_output`.